**Q: Cron fires every 10 seconds against Anthropic's usage and cost endpoints, all day. Too much?**

Yes, for a job that runs continuously. The legacy Usage and Cost API for Claude Console organizations supports sustained polling at once per minute, so slow the schedule to that rate. Going faster is acceptable in short bursts, such as when you download the pages of a paginated result.

If the 10-second interval exists to keep a dashboard refreshing, cache the results and have the dashboard read from your cache. Extra calls gain little anyway: usage typically appears within about 30 minutes after a request completes, and cost data is daily.